**Q: What does the ID look like when I point a Claude API Workspace at External Storage? A colleague on AWS has an S3 ARN there, and mine doesn't look like that.**

Both forms are valid, depending on the platform. Inside a Workspace's `inference_data_privacy` (beta Create Workspace, `POST /v1/organizations/workspaces`, with `efs-2026-10-01` in the `anthropic-beta` header), an external setting for `safeguards_storage` or `transcripts_storage` is an object with `type: "external"` and `external_storage_id`. The External Storage ID starts with `estrg_`.

```json
{ "type": "external", "external_storage_id": "estrg_..." }
```

Through Claude Platform on AWS, storage whose `provider_config.type` is `aws` has its bucket ARN as its ID instead:

```
arn:<partition>:s3:::<bucket_name>
```

Here `<partition>` is the partition of the bucket's region.